**Sorting exercise: whose key encrypts each item?**

An organization on Claude Platform uses customer-managed encryption keys (CMEK). Its working workspace and its Default Workspace both have a key, and everything below was written after the key took effect. Label each item "customer's key" or "Anthropic's key."

1. A spreadsheet uploaded with the Files API.
2. An image sent inline with a request.
3. Data that the Skills API stores at rest.
4. Data that the code execution tool stores at rest.
5. An OAuth token saved as a Claude Managed Agents (beta) vault credential.
6. The signing secret of an organization webhook (beta) endpoint.
7. The URL of that same endpoint.
8. A member's email address.

**Answers**

1 and 2: customer's key. The upload route makes no difference for files and attachments, and message content is covered as well.

3: customer's key, as is Batch API data at rest.

4: customer's key. The same holds for MCP and tool configuration and for data stored at rest by web search, web fetch, bash, text editor, structured outputs, computer use, browser use, and three beta features: the MCP connector, advisor tool, and context management.

5: Anthropic's key. Vault credential values, client secrets included, are write-only and never come back in API responses.

6: customer's key, but only because the Default Workspace uses one. The endpoint's name and description follow the same rule.

7: Anthropic's key, along with event types and every other endpoint field. The webhooks stay available on the Claude API, but key-dependent endpoints lose their events while Anthropic can't use the Default Workspace's key.

8: Anthropic's key. So are names, profile pictures, and user profile fields such as `name` and `metadata`. Keep sensitive personal data out of profile `metadata`.